**SDK spellings of `slack_channel_id` and `slack_workspace_id`**

`slack_channel_id` and `slack_workspace_id` identify a Slack channel and a Slack workspace in the Claude Tag API, a beta API for Claude Enterprise organizations. The Java, PHP, C#, and Go SDKs rename them:

| API name | Java | PHP | C# and Go |
| --- | --- | --- | --- |
| `slack_channel_id` | `slackChannelId` | `slackChannelID` | `SlackChannelID` |
| `slack_workspace_id` | `slackWorkspaceId` | `slackWorkspaceID` | `SlackWorkspaceID` |

Java ends the names with `Id`, whereas PHP, C#, and Go end them with `ID`.